Seeing `claude-haiku-5-5` without a date suffix, a developer might take it for a pointer to some dated ID. It is a pinned snapshot in its own right, like every Claude model ID, and dateless IDs have been the form since the 4.6 generation. The shorter name that resolves to a dated ID exists for models earlier than 4.6. That convenience pointer is the Claude API alias, which for dateless models is identical to the ID.